`@JsonIgnore` and `@JsonProperty` are Jackson annotations that adjust which members of a Java class reach the structured outputs JSON schema derived by the Claude Java SDK. `@JsonIgnore` excludes a `public` field or getter, which would otherwise be included. `@JsonProperty` includes a non-`public` field or getter, which would otherwise be left out.

```java
static class Book {

    public String title;

    @JsonIgnore
    public String genre;   // excluded

    @JsonProperty
    private String isbn;   // included
}
```